At a small staffing agency, a recruiter mentions in team chat that a client has gone quiet, while the same client's deal has sat untouched in the sales tracker. The owner checks each tool separately and never connects the two. The business-pulse skill in Anthropic's small-business plugin is built to catch such links. It calls this cross-connector synthesis, meaning the joining of signals from different connected tools, and says it is where the skill "earns its keep." The skill's own example matches the agency's case: if a Slack message connects to a stalled HubSpot deal, Claude surfaces that link in the #1 Priority section of the pulse. According to the skill, synthesis is what makes the pulse more useful than checking each tool on its own.